**Removed sampling parameters: `temperature`, `top_p`, `top_k`**

The sampling parameters `temperature`, `top_p` and `top_k` are removed in Claude API version `2026-10-21`. A Messages request or Message Batch request that includes any one of them gets a 400 error. The value makes no difference: sending a parameter at its default, such as a `temperature` of 1.0, is rejected too. All three have to be deleted from requests. The latest major versions of the Anthropic SDKs and the `ant` CLI no longer offer these parameters.